**`speed` on a `fallbacks` entry**

`speed` on a Claude Messages API `fallbacks` entry is the inference speed mode for that substitute model's attempt, either `"standard"` or `"fast"`. With the `server-side-fallback-2026-07-01` beta header, an entry that leaves it out runs at `fast` only when the request sets `speed` to `fast` and the organization can use fast mode on the fallback model. Otherwise, or when the field is `null`, the attempt runs at `standard` speed.

```json
{
  "fallbacks": [
    {"model": "<substitute model>", "speed": "standard"}
  ]
}
```